**Getting skills and plugins to migrate to Claude Enterprise**

For users to keep their skills when Claude Desktop moves from a cloud provider to Claude Enterprise, an admin has to enable two organization settings, and custom roles additionally need the skills permissions under **Organization settings > Roles**. Bringing over plugins and plugin marketplaces takes only one of the two. Both are found in **Organization settings > Plugins & skills > Policy**. The one that skills, plugins, and marketplaces all depend on is **User-created skills**, and the second one that skills also require is **Skill and plugin security scanning**.